**Configurations carried forward**

The carried-forward set in a measured latency search is chosen after configurations (Claude model, effort and thinking combinations) that survived the quick first pass on a task subset have run the full eval. It holds the best configuration within the cost limit per task, the best at no more than today's cost where that is a different one, and every configuration tied with either. A tie means the chosen test for a difference in seconds can't separate them.